What changed in the agent's notes since yesterday's deploy? For a Claude Managed Agents memory store (public beta), the answer is a listing of memory versions, the immutable snapshots of each mutation, cut off at that moment. The list is paginated and starts with the most recent change. Set the lower bound with `created_at_gte`, and add `created_at_lte` if the period also needs an end. A Python SDK call to `memory_versions.list` with a lower bound only:

```python
recent = client.beta.memory_stores.memory_versions.list(store.id, created_at_gte=deploy_time)
```